# Flagged Versus Decided: Trade Secret Issues Compared

In Anthropic's claude-for-legal repository, the ip-legal plugin's `infringement-triage` skill tells Claude to raise trade secret issues as flags and leave conclusions to an attorney. The table compares four issues.

| Issue | What Claude is told to surface | Condition or limit |
|---|---|---|
| Protective measures | Which measures exist and which are missing | No ruling on whether they were reasonable, since that is fact-specific |
| Inadvertent disclosure | Whether the discloser had a duty, and whether the recipient knew or had reason to know of the breach | Posed as questions about the facts |
| Reverse engineering | Whether it is plausible on the facts | A defense only if the means were lawful |
| Preemption | Whether state tort claims might be preempted by the UTSA | The outcome varies by jurisdiction |

Preemption means that the state trade secret statute, the Uniform Trade Secrets Act (UTSA) as a state applies it, displaces other claims. The tort claims the skill names are unfair competition, conversion and breach of confidence. It notes that some jurisdictions preserve contract claims, while others preempt most tort claims that address the same facts.

Two of these issues, preemption and reverse engineering, also appear in the memo section titled "Defenses and thresholds." That section is mode-specific, because the skill also covers trademark, copyright and patent matters. Its other entries are the dilution fame threshold, the registration prerequisite, the § 512 safe harbor, invalidity, inequitable conduct, consent, license, laches and the statute of limitations. The template's instruction for all of them is "Flag each."